**I assumed the performance-optimization command in Anthropic's CLAUDE.md article was backend-only. Is that so?**

No, it includes a Frontend Performance checklist with six items. The example performance-optimization.md, a custom Claude Code slash command shown in Anthropic's November 25, 2025 guide, directs Claude to look for render-blocking JavaScript or CSS and for missing code splitting or lazy loading. Unoptimized images or assets are on the list, as are excessive DOM manipulations or reflows. The last two entries are missing virtualization for long lists and the absence of debouncing or throttling on expensive operations. These browser-side checks sit in the same file as the database, algorithm, memory, async, network and caching checks.